# Who decides what Claude can reach: four changes in Claude Code 2.1.290

Four items in the October 5, 2026 release concern the scope of access or who is allowed to set it.

The first concerns the browser. Claude in Chrome could no longer be turned on by a project's settings files after this release. The choice rests with the person running Claude Code, who uses `/chrome`, user settings or the flag at launch:

```bash
claude --chrome
```

The second concerns Claude Tag, which is Claude in Slack. Creating a custom connection in an access bundle gained an optional field called Path prefixes. An admin who fills it in can limit the connection's allow rule to those paths, so that the rule doesn't cover the entire host.

The third concerns example code. The `claude-api` skill includes examples for Managed Agents, and the release changed them in two ways: web tools are turned off unless the agent needs them, and the permission policy is `auto`.

The fourth makes managed settings, the ones an organization controls, easier to understand. A user may configure sandbox allowRead paths or allowed domains that managed settings then ignore, and 2.1.290 added a warning for that case in `/status` and in doctor. A separate warning was added for a managed settings file that is a link pointing to a file outside the managed settings folder.